**Network paths as Claude Code working directories**

Most network paths can't be added as working directories, the folders whose files Claude has access to in Claude Code. A UNC share such as `\\server\share` is one example. The reason is that looking up such a path can contact the host it names. Windows users have a workaround: map the share to a drive letter, then pass that drive with `--add-dir` when launching Claude Code.

```bash
claude --add-dir <path>
```

Here `<path>` is the mapped drive.